The Anthropic Python SDK turns Claude Models API records into objects with typed attributes, and `capabilities` is typed as well. Over raw HTTP the same data is nested JSON, such as `"image_input": {"supported": true}`, but the Python object cannot be indexed like that JSON. Bracket access raises `TypeError`, and dot notation is required.

```python
m = client.models.retrieve("claude-opus-4-8")
# m["capabilities"] raises TypeError
if caps := m.capabilities:
    vision = caps.image_input.supported
```